Rewriting the request body gets nowhere when the real block is an organization setting. If all Claude API calls to Claude Mythos 5, 5.1 or 5.2, Claude Fable 5, 5.1 or 5.2, or Claude Opus 5.6 (absent authorization) come back as 400s, look at how long the organization retains data. Retention shorter than 30 days, or zero data retention (ZDR), produces exactly this pattern. Unless the user decides to enable retention, switch to a model that lacks the requirement, for example `claude-opus-5-5`.